**Resolving an "Abstract class error" with the Zoom SDK on Windows**

An "Abstract class error" while building against the Zoom Meeting SDK for Windows is a matter of virtual methods. Every one of them in an SDK interface has to be implemented, and the methods conditional on WIN32 are not exempt, according to the zoom-meeting-sdk-windows skill in Anthropic's knowledge-work-plugins repository. For this error the skill sends the developer to the document that lists the required virtual methods, which it calls Interface Methods.